Pensive's case study, published by Anthropic, reported four headline results for its Claude-powered AI teaching assistant in higher education. Grading time was cut in half, and the feedback cycle became 60x faster, with grading done in minutes instead of days. Student midterm scores in large introductory computer science courses increased by 7%. Students also asked 5x as many questions during discussion sections.